`write-follow-ups` is the skill in MakeBox's Lead Follow-Up for GoHighLevel plugin that writes a reply or follow-up to a lead or customer as an SMS or email, for one recipient or many. It shows the draft for approval, then sends it from GoHighLevel and checks delivery.